**Wouldn't missing access to a Claude API beta come back as a permissions error?**

*My handler treats every 400 on `anthropic-beta` as a typo and tells the developer to fix the spelling. I expected a different status for betas our org isn't enabled for.*

That handler will mislead people. When your organization requests a beta it has no access to, the Claude API returns `400` with type `invalid_request_error`, which is the same response an invalid beta name gets. The message about "Unexpected value(s)" for the `anthropic-beta` header appears in both cases.

Have your handler report two possible causes. The name may differ from the documented one, or the name may be correct and your organization doesn't have access to that beta. Comparing the string with the documented name shows whether the first cause applies.